**Runbook: moving a C# Claude tool from a laptop to a job with its own key**

Use this runbook when a program built on the Anthropic C# SDK must start running with one specific API key.

1. **Confirm the dependency.** The project needs the `Anthropic` package (`dotnet add package Anthropic`) and `using Anthropic;`, which makes `AnthropicClient` available.

2. **Note how the laptop authenticates.** `AnthropicClient client = new();` is the preferred form for local development. It resolves `ANTHROPIC_API_KEY`, `ANTHROPIC_AUTH_TOKEN` or an `ant auth login` profile from the environment.

3. **Inject the key only where it is required.** Setting `ApiKey` explicitly is meant for that case alone. Read the value from outside the code and never hardcode it.

4. **Guard against null.** Any assignment to `ApiKey`, null included, stops the client from reading an `ant auth login` profile. The `?? throw` below turns a missing variable into an exception. A build that still depends on the profile must not assign `ApiKey` at all.

5. **Run a smoke test** against Claude Opus 5.6:

```csharp
using Anthropic;
using Anthropic.Models.Messages;

AnthropicClient client = new() {
    ApiKey = Environment.GetEnvironmentVariable("MY_API_KEY") ?? throw new Exception("MY_API_KEY is not set")
};

var response = await client.Messages.Create(new MessageCreateParams
{
    Model = "claude-opus-5-6",
    MaxTokens = 16000,
    Thinking = new ThinkingConfigAdaptive { Display = Display.Summarized },
    Messages = [new UserMessageParam { Content = "Solve: 27 * 453" }],
});

foreach (var block in response.Content)
{
    if (block.TryPickThinking(out ThinkingBlock? t))
        Console.WriteLine($"[thinking] {t.Thinking}");
    else if (block.TryPickText(out TextBlock? text))
        Console.WriteLine(text.Text);
}
```

6. **Read the output.** The `TryPick*` methods narrow each content block to a concrete type, so this single loop prints thinking blocks with a label and text blocks plainly.